**Decision guide: reading a webhook endpoint's status in the Anthropic Terraform provider**

The `anthropic_beta_organization_webhooks` data source, part of the public beta Anthropic Terraform provider, lists webhook endpoints in its `items` attribute. Two read-only attributes on each entry explain an endpoint's status. The `state` attribute says whether deliveries are sent to the endpoint and is either "disabled" or "enabled". The `disabled_reason` attribute says why Anthropic disabled the endpoint automatically.

**If `state` is "enabled":** deliveries are sent, and `disabled_reason` is an empty string. Check `enabled_events`, a Set of String, to see which event types are delivered to the endpoint.

**If `state` is "disabled" and `disabled_reason` has text:** Anthropic disabled the endpoint automatically, and the text gives the reason. To enable the endpoint again, use the API.

**If `state` is "disabled" and `disabled_reason` is empty:** this matches an endpoint that you disabled yourself, because the attribute stays an empty string in that case.

**If you want to stop deliveries to an enabled endpoint:** disable it through the API. Terraform does not change `state` in either direction.

Before acting, confirm which endpoint you are looking at. The `id` attribute is the ID of the webhook endpoint. The `name` attribute gives a short label and `description` holds notes about the endpoint, but each of those two is an empty string when none was given, so they may not help to tell endpoints apart.